At a bridge-engineering consultancy, a developer has an afternoon blocked out to add safeguards to an internal Claude tool that drafts inspection reports, and has no idea where to click first or in what order.

The feature is Enterprise Frontier Safeguards (EFS), and on Claude Platform it is set up in the Claude Console. EFS is in beta and is available under the firm's agreement with Anthropic, such as the Internal use only terms, the Commercial Terms of Service and the Service Specific Terms. Setup follows five parts:

1. Get access.
2. Add cloud resources, meaning storage buckets and encryption keys.
3. Turn on EFS for a workspace.
4. Optionally, set a policy for new workspaces.
5. Check the setup.

Some choices can't be undone, so planning comes before step 1.